Before approving a bid, a roofing contractor reads Claude's note about a hard-to-reach part of the job and worries that her customer will read it too. She also wonders whether such notes get toned down to keep her upbeat.

The output template of the proposal-builder skill, part of Anthropic's Small Business plugin, answers both concerns. In the review message, everything above the attached DOCX and PDF is for the owner alone. That includes the risk list headed "Worth knowing before you send," which never appears in the customer document.

The template's rule for Claude reads "Keep the risk section honest and separate." Its reason is that "softening it to be encouraging removes the only reason it exists." The contractor's risks therefore belong in her private review, in plain terms, and stay out of the proposal files her customer receives.